# Worked example: a Tier 2 MCP SDK considers Tier 1

SEP-1730 (created 2025-10-29) places Model Context Protocol (MCP) SDKs in Tier 1 "fully supported", Tier 2 "commitment to be fully supported" or Tier 3 "Experimental". Tier 1 means a full, well-supported protocol implementation, Tier 2 an established one actively working toward full support, and Tier 3 an early-stage or specialized one. The example uses the accepted design; later changes are found in the current MCP specification and changelog.

Suppose a hypothetical Tier 2 SDK now passes all conformance tests, and its maintainers begin the advancement process with a self-assessment.

**Documentation.** Their guides cover core features only. That satisfies Tier 2, but Tier 1 asks for comprehensive documentation with examples for all features, so this is a gap. Their published dependency update policy is required at both tiers and is already in place.

**Option A: close the gap and apply.** After writing the missing documentation and checking the remaining Tier 1 criteria, they submit an advancement request with evidence. A two-week community review follows, then validation through automated conformance testing and GitHub issue statistics. The MCP maintainers decide the tier.

**Option B: remain in Tier 2.** If they still aim for Tier 1, their published roadmap must show that intent. If they will stay indefinitely, they publish a transparent roadmap covering the SDK's direction and why it is not feature complete.

**What changes for relegation.** In Tier 2, the SDK can be relegated when 20% of compliance tests fail continuously for four weeks. In Tier 1, compliance tests failing continuously for four weeks is enough. Issues not addressed within two months are also grounds for relegation.